**My batch creation call returned without complaint, so all my requests must be well-formed. Can I stop worrying about typos in the parameters?**

A successful create call doesn't prove that. The Message Batches API, which processes Claude Messages requests in bulk, validates the `params` object of each request asynchronously. `params` is the part holding the ordinary Messages fields such as `model`, `max_tokens` and `messages`. Any validation errors come back only when processing of the entire batch has ended, so a malformed field can stay hidden for the whole run.

To catch mistakes earlier, test the request shape against the regular Messages API before building the batch. Send a representative `params` payload there, fix whatever is wrong, and then submit the full list.